Any path that suits your server can receive verdict requests from Anthropic, because no required suffix gets added to the address. What your server cannot do is redirect the request elsewhere: the address must already point at the final destination. The reason both rules concern the full address is that in Inference hooks, available to Claude Enterprise organizations, the whole URL the administrator configures is itself the endpoint.